The `model_changed` type means that a request named a different `model` than the previous request it was compared with. Claude API cache diagnostics reports it because the prompt cache is per-model. Typical triggers are a router, an A/B test or a fallback selecting another model partway through a conversation. The remedy is to hold `model` constant within a cached conversation.

```json
"diagnostics": {
  "cache_miss_reason": {
    "type": "model_changed",
    "cache_missed_input_tokens": 41850
  }
}
```